**Q: My Zoom Video SDK app on Linux runs headless and has to feed in its own audio and video. Which classes stand in for real devices?**

Look at the virtual devices in the Zoom plugin's Linux API reference. `IZoomVideoSDKVirtualAudioMic` is a virtual microphone for audio injection, and `IZoomVideoSDKVirtualAudioSpeaker` is a virtual speaker for headless use. `IZoomVideoSDKVideoSource` and `IZoomVideoSDKShareSource` are the video and share sources for injection. Preprocessing uses `IZoomVideoSDKVideoSourcePreProcessor` for video and `IZoomVideoSDKSharePreprocessor` for share; the two names capitalize "preprocessor" differently.

Four of these types appear as fields of the `ZoomVideoSDKSessionContext` struct:

```cpp
IZoomVideoSDKVideoSource* externalVideoSource;
IZoomVideoSDKVirtualAudioMic* virtualAudioMic;
IZoomVideoSDKVirtualAudioSpeaker* virtualAudioSpeaker;
IZoomVideoSDKVideoSourcePreProcessor* preProcessor;
```